A product manager named Grace has two hundred Claude responses from a test run of a travel planner and no agreed way to mark them. Her team is arguing over who, or what, should do the scoring.

Three common grading methods are named in the Claude Cookbook recipe "Building evals" (March 3, 2024):

- **Code-based grading** uses standard code, mostly string matching and regular expressions. It is very fast and highly reliable, but many evaluations do not allow it.
- **Human grading** has a person compare each answer with the golden answer (the reference) and assign a score. It works on almost any task but is slow and expensive.
- **Model-based grading** means writing a grader prompt so that Claude scores the outputs.

Grace can score airport codes with code and use a grader prompt for free-form itinerary answers, mostly avoiding designs that require people.